"How close are we to our limit?" writes the finance lead of a dental chain that pays for an appointment-reminder app's Claude usage through its own organization. The app's support team has been answering with hand-made spreadsheets.

Customers of Linked billing (Claude Platform OAuth, beta) can read this in the Claude Console themselves. Their Linked platforms page, at https://platform.claude.com/keys/linked-platforms, is open to members of their organization who hold the Admin or Billing role.

The page carries two kinds of figures that refresh at different speeds. The app's spend this month, shown against the customer's cap, appears within about a minute. The app's cost and usage this month update every few hours, so they can trail the spend figure. When spend through the app reaches the cap, the Claude API refuses the requests with `linked_organization_spend_limit_reached`.